Forty repositories, and nobody at the farm cooperative's software team knows which of them reach Claude through the Anthropic-run service on Google Cloud. One developer decides to write an inventory script and needs strings to search for.

Claude Models on Google Cloud (Anthropic managed), the Claude API operated by Anthropic and accessed through a Google Cloud project, leaves three marks:

1. **The SDK client's name** contains `GoogleCloud`, as in `AnthropicGoogleCloud`. Go spells it in lowercase, `googlecloud`, so the search must cover both forms.
2. **The request host** is `claude.googleapis.com`.
3. **The IAM roles** (Google Cloud's permission grants) are `roles/claude.admin`, `roles/claude.user` and `roles/claude.viewer`.

```bash
grep -rE "GoogleCloud|googlecloud|claude\.googleapis\.com|roles/claude\." .
```

Repositories that show a client name containing `Vertex` or a host containing `aiplatform` belong on a second list. They use Vertex AI, the separate offering that Google operates.